**A pause that needs an administrator and may come back**

An agent's creator on a self-hosted Claude Managed Agents server who isn't an administrator can meet a pause that they can't lift. If an administrator then lifts it, the agent may be paused once more at the following check. Both behaviors belong to the automatic pause from risk detection. An administrator looking for the unpause action in the server's console finds it under the name **Resume**.